**Small model in production, tuning it against an eval. Can a bigger one do the failure analysis, or does that spoil the results?**

Using a bigger one is allowed, and it is often worth it. An eval hillclimb on a Claude app has two separate roles. The model under test runs the eval cases and produces the transcripts that get scored. The diagnosing model reads those transcripts and proposes the next change.

Nothing requires the two to be the same model. The score still comes from the model under test, while a stronger model handles diagnosis. In the `/claude-api hillclimb` workflow, the diagnosing model is treated as a free choice unless you object, so say so during setup if you want the same model in both roles.